**I assumed my MCP server's token goes in the agent definition, next to the URL. Where do I put it in Claude Managed Agents?**

The token doesn't go on the agent. In Managed Agents, the agent declares the MCP server with no authentication; in the Claude PHP SDK that declaration is a name and a URL. Credentials for that MCP server URL are stored in a vault, which is a container for credentials, and the session attaches the vault when it is created:

```php
$session = $client->beta->sessions->create(
    agent: $agent->id,
    environmentID: $environment->id,
    asyncTools: ['type' => 'enabled'],
    vaultIDs: [$vault->id],
);
```

The work is split three ways: the agent says which server to use, the vault holds the credential for that server's URL, and the session's `vaultIDs` brings that vault into the run.